**The new encryption key is set and the server starts, so why are stored credentials broken? This is self-hosted Claude Managed Agents, upgraded from 0.14.0, where we ran without a key.**

Setting `CMA_STORE__CREDENTIALS_ENCRYPTION_KEY` is only half of the job. That database setting lets the server start, since releases after 0.14.0 need an encryption key. Credentials stored while you had no key stay unusable until you run one more command after the upgrade:

```bash
cma-server reseal
```

This step applies to deployments that come from 0.14.0 or earlier and had no encryption key. If you have other installs in the same state, put both items in the plan: set the key before starting the new release, then reseal once the upgrade is done.